The Readwise plugin for Claude handles Reader documents with these six tools:

- `reader_search_documents`
- `reader_create_document`
- `reader_list_documents`
- `reader_get_document_details`
- `reader_move_documents`
- `reader_bulk_edit_document_metadata`

Between them they search documents, create a document, list documents, get a document's details, move documents and edit document metadata in bulk. Each name carries the `reader_` prefix, which the plugin uses for its Reader tools.